A developer embedding a sandbox in her Linux desktop app tries to hide every certificate file on the disk with `/**/*.pem`. A test command reads one of those files without trouble.

On Linux, a `denyRead` or `allowRead` glob in Anthropic Sandbox Runtime (srt) needs a literal directory to start from; a relative pattern starts at the current directory. A pattern with a wildcard in its first path component, such as `/**/*.pem` or `/opt*/keys/**`, is skipped. A skipped pattern hides nothing: as a `denyRead`, or as the path of a `mode: "deny"` credential file, it leaves every matching file readable.

The skip is easy to miss. `SandboxManager.getLinuxGlobPatternWarnings()` returns each such entry as configured, after the skipped write patterns, for the embedding application to show. The only other sign is a line under `SRT_DEBUG`. She displays those warnings in her app and rewrites the rule to begin at a real directory, as `certs/*.pem` does.